**Joint UMAP in the scvi-tools label transfer reference**

In the bio-research plugin of Anthropic's knowledge-work-plugins repository, the scvi-tools label transfer reference computes a combined UMAP on `adata_combined`, the object that joins reference and query cells. Neighbors are computed from the scANVI latent representation stored as `X_scANVI`. The plot is colored three ways, by `dataset`, `cell_type` and `predicted_cell_type`, and is arranged with `ncols=2`. Here `sc` is scanpy.

```python
sc.pp.neighbors(adata_combined, use_rep="X_scANVI")
sc.tl.umap(adata_combined)

sc.pl.umap(
    adata_combined,
    color=["dataset", "cell_type", "predicted_cell_type"],
    ncols=2
)
```